**Programs that read the session token before it refreshed**

On a Claude Code self-hosted runner behind the self-hosted Agent Proxy, a session's token refreshes, and a program that the session launched earlier may have read the token before that happened. Restarting the program from the session resolves the problem. The symptom to recognize is a 401 response from the Anthropic API inside that program, although a stale token is only one possible cause of such a response.